Ines trains new staff at a design agency and has to explain a brand plugin in five minutes. Her trainees keep asking why the plugin has three kinds of parts and what happens when they type something.

The plugin is Tribe AI's Brand Voice for Claude Cowork, and its architecture gives each kind a distinct job. Skills provide domain knowledge and orchestrate workflows, and they activate automatically based on user intent. Agents handle heavy autonomous work: searching platforms, analyzing documents, parsing transcripts, generating content and validating quality. Commands are explicit user entry points that trigger the skill workflows.

So a trainee who types `/brand-voice:discover-brand` is using a command to trigger a skill workflow. A skill can also activate without a command, based on the trainee's intent, while the heavy searching and analysis is agent work.